Once a month, Jonas writes a digest of Anthropic product updates for a retail company, sorting each item by who should read it. One update is about defining Claude resources in infrastructure code, and he has to decide which team receives it and which kind of account it concerns.

The labels on the Claude changelog entry settle it. The entry, dated Dec 3, 2026, marked Beta and titled "Manage the Claude Platform with Terraform", announces the Anthropic Terraform provider, which manages Claude Platform resources as code. It lists three labels:

- Surface: CLI
- Department: Engineering
- Account type: API

Jonas therefore files the item under Engineering, notes CLI as its surface and API as its account type, and adds that resource types and arguments can change during the beta.